An HR analyst wants to see which departments pay their top earner more than three times what their lowest earner makes, but she cannot write grouped SQL. This very question is the test case for the self-improving pipeline in the Claude Cookbook guide "Text to SQL with Claude" (September 23, 2024), a Python notebook whose model setting is `claude-sonnet-5-5`. The pipeline generates SQL, runs it, and retries if an error occurs. In the output shown in the guide, the first attempt executed successfully:

```sql
SELECT
    d.name,
    MAX(e.salary) / MIN(e.salary) as salary_ratio
FROM
    departments d
    JOIN employees e ON d.id = e.department_id
GROUP BY
    d.id, d.name
HAVING
    MAX(e.salary) / MIN(e.salary) > 3;
```

The query joins `departments` to `employees`, groups by department id and name, and applies the ratio condition in `HAVING`. On the guide's SQLite test database it returned ten departments, with ratios from 3.106824 (Engineering) to 4.888909 (Legal).